Rafael is writing a Rust worker that tags support tickets with Claude. He has started on a helper that looks up his API key in the environment, and he suspects that he is rebuilding something that already exists.

The Anthropic SDK for Rust (the `anthropic` crate, currently in public beta) has a constructor for this. `Client::from_env()` creates a client and reads the API key from the environment variable `ANTHROPIC_API_KEY`:

```rust
use anthropic::Client;

#[tokio::main]
async fn main() -> anthropic::Result<()> {
    let client = Client::from_env()?;
    Ok(())
}
```

Rafael sets `ANTHROPIC_API_KEY` in the environment where the worker runs and deletes his helper. The call is followed by `?` inside a function that returns `anthropic::Result<()>`, so an error passes up to the caller. The resulting `client` is what he uses to send requests to the Claude API.